Two descriptions of the same preserved-thinking break can disagree: one from diffing captured requests locally, and one from the header that the Claude API itself returns. On models like Claude Mythos 5.1 and Claude Haiku 5.5, which check replayed thinking blocks against the conversation that produced them, trust the API's header. The local label uses the API's words, as in `pattern=system_rerendered`, but it remains an estimate. That label is the `pattern` value reported by the script `prefix_diff.py`.